Identifying the machine that a Claude Code session ran on relies on two OpenTelemetry resource attributes: `host.name` for the machine's name and `host.id` for its ID. Neither is added by default. From v2.1.326 onward, giving `OTEL_RESOURCE_INCLUDE_HOST` the value `1` adds them. A project or local settings file won't work for this, because Claude Code ignores the variable there. Use user settings, managed settings, or your shell:

```json
{
  "env": {
    "OTEL_RESOURCE_INCLUDE_HOST": "1"
  }
}
```